Tomás publishes a Claude Code plugin that includes a hook written as a shell command. It works on his laptop, but one user reports failures, and that user's plugin folder has a space in its path. The hook command refers to `${CLAUDE_PLUGIN_ROOT}` without quotes, and an unquoted reference breaks on plugin paths that contain spaces.

The `claude plugin validate` command catches this mistake. Claude Code 2.1.281 (September 23, 2026) added a warning to it for shell-form hooks that leave `${CLAUDE_PLUGIN_ROOT}` unquoted. Tomás runs `claude plugin validate` on 2.1.281 or later, sees the warning, and puts quotes around the variable:

```
"${CLAUDE_PLUGIN_ROOT}"
```

That release also helped his user: plugin hook-failure errors began naming the plugin at fault, so someone with several plugins installed can tell whose hook failed.